Building a dashboard on the Claude Code Analytics API means knowing which day, person and environment each set of metrics belongs to. The day appears as an RFC 3339 timestamp in UTC, such as `2025-09-08T00:00:00Z`, under `date`. Who did the work is under `actor`, and the organization's UUID is under `organization_id`. Account type, environment, subscription and remote-versus-local usage come from `customer_type`, `terminal_type`, `subscription_type` and `is_remote`. Together these seven fields are the record's dimensions.